**`client.beta.organization.external_storage.create` in use**

`client.beta.organization.external_storage.create` is how the Anthropic Python SDK creates an External Storage, Anthropic's record of a bucket for customer-owned storage in Enterprise Frontier Safeguards (EFS, beta). It takes a `display_name` and a `provider_config` that identifies the Amazon S3 bucket. The call needs an `org:admin` access token in `ANTHROPIC_AUTH_TOKEN`, with `ANTHROPIC_API_KEY` unset.

```python
client = anthropic.Anthropic()

storage = client.beta.organization.external_storage.create(
    display_name="Claude retention",
    provider_config={
        "type": "aws",
        "account_id": "111122223333",
        "bucket_name": "acme-claude-retention",
        "region": "us-east-1",
    },
)

print(f"id: {storage.id}")
print(f"status: {storage.status.type}")
```